**Who is allowed to change retention periods in Claude?**

*I manage a few projects in our Claude organization and assumed anyone on the account could change how long data is kept. Can't I just do it myself?*

Only if you hold one of two roles. Setting a custom retention period for an organization requires the Primary Owner or Owner role, so managing projects isn't enough. The feature itself, called custom data retention controls, is available to customers on the Claude Enterprise plan, and it governs how long Claude stores chats and project data. If your organization is on Enterprise and you have neither role, ask a Primary Owner or Owner to make the change for you.